**Bug report closed as expected behavior: chat panel stays empty after a user types**

*Product: internal chat UI on Claude Managed Agents (beta, header `managed-agents-2026-04-01`) with async tools.*

**Reported.** During a long data import, a tester typed "are we close?" while the agent's script was open. The API accepted the `user.message`, but our panel, which renders `agent.message` events, showed nothing. The tester suspected that we had sent the message too early.

**Findings.** The send was valid. A client need not wait for idle, and the API takes a `user.message` even at `requires_action`, although a few cases remain in which it rejects one.

Acceptance says nothing about when an answer appears. The agent can respond while its scripts are still going, it can read the message later, or its reply can wait until a script gives output. There is also a path with no visible answer: when the agent starts a script or a wait in the same response as its reply, that text might never arrive as an `agent.message` event.

**Side question from the tester.** The typed message could not have approved the pending call or canceled the import. A message neither allows nor denies a call. It also leaves calls and scripts open, except after some stops.

**Changes.**

1. Add a "Request status" button that sends a message explicitly asking for a report. This makes a report more likely while scripts are open, without guaranteeing one.
2. Remove the spinner logic that expects one `agent.message` for each message sent.
3. Reword the `system.message` we send with import results. It can take effect before the agent reads the script's output, so it shouldn't assume that output has been read.